**Users keep landing on the old login system**

Midway through a migration, an identity engineer at a freight company listed both the retiring login server and its replacement in her remote MCP server's metadata. She expected Claude to choose between them. Dispatchers who add the server as a connector in Claude are always sent to the old one.

```json
{
  "authorization_servers": [
    "https://old-auth.example.com",
    "https://new-auth.example.com"
  ]
}
```

Claude's OAuth client uses only the first entry in the `authorization_servers` list, the metadata field that names the servers handling sign-in. Later entries go unused, so a second entry can't act as a backup. To move the dispatchers over, she places `https://new-auth.example.com` first. This behavior is more specific than the MCP authorization specification, and it applies in claude.ai, Claude Desktop, Claude mobile, Claude Code and Cowork.